# Walkthrough: getting oriented in Claude Code 2.1.92

This walkthrough covers features that a new user could meet in version 2.1.92 of Claude Code, Anthropic's terminal coding tool, and gives the release in which each arrived.

**Logging in through Amazon Bedrock.** On the login screen, selecting "3rd-party platform" leads to an interactive Bedrock setup wizard, new in 2.1.92. It takes the user through AWS authentication, region configuration, credential verification and model pinning.

**Choosing the display.** Launching with `CLAUDE_CODE_NO_FLICKER=1`, an opt-in since 2.1.89, gives flicker-free alt-screen rendering with virtualized scrollback.

**Learning the features.** The `/powerup` command, added in 2.1.90, offers interactive lessons with animated demos. A lighter addition came in 2.1.89 for April 1st: `/buddy`, which hatches a small creature that watches you code. To read about changes, `/release-notes` opens an interactive version picker as of 2.1.92.

**Recognizing a remote session.** Remote Control session names start with the machine's hostname by default in 2.1.92, as in `myhost-graceful-unicorn`. The flag `--remote-control-session-name-prefix` overrides that prefix.

**Following usage.** Two aids in 2.1.92 depend on the plan. Subscription users see a per-model and cache-hit breakdown in `/cost`. Pro users who come back to a session after the prompt cache has expired see a footer hint estimating how many tokens the next turn will send uncached.